**Where does each sentence go? Sorting the text of a Claude API request in Python**

Text for a request arrives in several kinds, and each kind has a place. The call below uses the Anthropic Python SDK (the `anthropic` package) with Claude Opus 5.6.

```python
client = anthropic.Anthropic()

message = client.messages.create(
    model="claude-opus-5-6",
    max_tokens=1024,
    system="You are a helpful coding assistant specializing in Python.",
    messages=[
        {"role": "user", "content": "How do I sort a list of dictionaries by key?"}
    ],
)

print(message.content)
```

**A sentence that says who Claude should be** goes in `system`, the system prompt. Such a role focuses the behavior and tone of current Claude models, Claude Opus 5.6 included, on the use case. The one above is a single sentence, and that length already has an effect.

**The question from the user** goes in `messages`, as an entry with `"role": "user"`. That key marks the speaker of the message and is unrelated to the role text in `system`.

**The reason for a rule** goes right beside the rule. For an assistant whose answers are spoken, "NEVER use ellipses" works less well than "Your response will be read aloud by a text-to-speech engine, so never use ellipses since the text-to-speech engine will not know how to pronounce them." The explanation reveals the goal, which gives Claude something to generalize from.

**Mixed material** goes in XML tags. Once directions, background, examples and variable input share one prompt, a separate tag for each type lowers the chance of misinterpretation:

```xml
<instructions>Explain why the code fails.</instructions>
<context>The script sorts customer records.</context>
<input>{{USER_CODE}}</input>
```